Anthropic's `/chronology` skill, in the litigation-legal plugin of the claude-for-legal repository, carries a warning about privilege waiver. Content extracted from a privileged document into a chronology that is later shared can risk waiver, the skill says, depending on who receives it and under what doctrine. Common-interest, joint-defense, Kovel and work-product protections may apply. The skill calls waiver analysis fact-specific and says to get counsel sign-off before distributing.